The tooling lead at a logistics company has built dozens of skills for Claude Code, each with a short description of what it is for. His organization uses Claude Code through Vertex. As the collection grew, descriptions were dropped from the long list, and he considered deleting skills just to keep the list short.

Claude Code 2.1.359, released on January 5, 2027, changed how long skill lists are handled on Bedrock, Vertex and Foundry. Descriptions are shortened to fit instead of being dropped. For his collection this means a skill in a long list keeps a trimmed description where it might earlier have lost the description altogether. The improvement was reported for those three providers, and he can confirm a machine's version with `claude --version`.